Before his team borrows ideas from Anthropic's published examples of task packages for Claude, an engineering manager named Oleg has to record the license terms in the project's dependency notes. His question is simple: under what terms were these examples released?

The README of the anthropics/skills repository states, "Many skills in this repo are open source (Apache 2.0)." Skills are folders of instructions, scripts and resources that Claude loads dynamically to improve performance on specialized tasks, and each one in the repository is self-contained in its own folder with a `SKILL.md` file.

Oleg should copy the wording as it stands. The statement says "many" skills are under Apache 2.0, which is not the same as saying all of them are, so his note should read "many skills, Apache 2.0" and not describe the whole collection with one blanket claim.